# Design note: an organization-wide CLAUDE.md for a mixed fleet

**Context.** Our developers run Claude Code on macOS, Linux, WSL, and Windows. We want common written guidance to reach Claude without each person copying it into their own files. Claude Code supports this through a managed CLAUDE.md, an instruction file deployed centrally by the organization.

**Scope.** The managed file applies to every user of a machine and to any repository they work in. We therefore limit it to guidance that is valid everywhere. Each team commits a project CLAUDE.md for advice specific to its own repository.

**Content.** A managed CLAUDE.md is the intended home for code style and quality guidelines, for data handling and compliance reminders, and for behavioral instructions for Claude. Our first version covers code style and behavioral instructions. All of it is guidance that shapes how Claude acts. Anything needing hard enforcement goes to managed settings, whose rules the client applies independently of Claude's decisions.

**Placement.** The file must sit at the managed policy location, which differs by platform:

| Platform | Path |
| :- | :- |
| Windows | `C:\Program Files\ClaudeCode\CLAUDE.md` |
| Linux and WSL | `/etc/claude-code/CLAUDE.md` |
| macOS | `/Library/Application Support/ClaudeCode/CLAUDE.md` |

**Distribution.** A configuration management system copies the file to developer machines; MDM, Group Policy, Ansible, and similar tools all serve. We plan to use MDM for the Macs, Group Policy for Windows, and Ansible for Linux.